During code review at a company that makes a game-testing bot, a new hire spots the string `managed-agents-2026-04-01` in the integration's configuration. It looks like a leftover date tag, and he proposes deleting it. The bot uses a long-running Claude agent and receives a callback whenever a test session pauses.

The string should stay, because it is a beta header. On Claude Platform, beta headers give access to experimental features and new model capabilities before they become part of the standard API. This one is the required header for Claude Managed Agents webhooks, the notifications that tell the bot's server about major session changes such as `session.status_idled` (the agent is awaiting input). Webhooks are in beta on every model, on both the Claude API and Claude Platform on AWS, so the requirement is the same whichever supported model runs the tests.